An item that a store cannot currently supply calls for two steps from the shopping agent in Anthropic's commerce-agents repository. First, the item is presented to the customer as unavailable. Second, any alternative put forward instead is introduced as a stand-in for it. Both steps are written into the "Shortlist and recommendation" part of the agent's `search-discovery` skill.